An architecture firm's agent reads uploaded floor plans and produces cost spreadsheets. After a cleanup script ran, the developer found the spreadsheets gone and the floor plans still there, the opposite of what she had wanted.

That outcome matches how deletion works in Claude Managed Agents (beta):

| Item | When the session is deleted |
| --- | --- |
| Files the session produced | Deleted with it |
| Files you uploaded | Not deleted |
| Memory stores | Not deleted |
| Vaults | Not deleted |

The spreadsheets were files the session produced, so they went with the session. The floor plans were uploads, so they stayed.

Her corrected script downloads the spreadsheets worth keeping first and then deletes the session. After that it separately deletes the uploaded floor plans, along with any memory stores and vaults that the firm no longer needs.